Organization-wide sharing is a setting that affects design systems as they move from standalone Claude Design (claude.ai/design) to Claude. If it is on at that time, most published design systems that aren't private are shared with everyone in the organization, and they show up in each person's design system menu. On individual plans, nothing is shared.